Combined search and fetch is the Claude API pattern in which the web search tool and the web fetch tool serve one request. Take `claude-opus-5-6` with both tools enabled, citations turned on for web fetch, and the prompt "Find recent articles about quantum computing and analyze the most relevant one in detail". Claude searches the web for relevant articles and picks the most promising results. It then retrieves their full content with web fetch and writes a detailed analysis that includes citations.